**The merge step's shortcut to step 3**

Step 2 of Anthropic's single-agent-loop-kit, "Merge two subagents", allows itself to be skipped in one case. If both subagents are thin and the merged agent would obviously be folded next, the pair can be folded straight into the main agent with step 3 instead. Folding means turning a subagent into a skill and tools in the main agent. The shortcut still counts as one change with one eval run.